**Docker Compose versus Kubernetes: where a gateway credential lives in self-hosted Claude Managed Agents**

A self-hosted Claude Managed Agents server can call models through a model gateway that you run. How the gateway's credential gets to the server depends on both the provider setting and the kind of install.

**Under the default provider** (the gateway accepts Claude API requests with one long-lived credential), `ANTHROPIC_BASE_URL` holds the gateway's address, and either `ANTHROPIC_API_KEY` or `ANTHROPIC_AUTH_TOKEN` holds the credential. Choosing the token means removing the API key in that same change, since a leftover key is what the server would send to the gateway.

- *Docker Compose:* The variables go in `.env`, which is also where the old key is found. Values in your shell take priority over that file, so begin each `docker compose` command with `env -u ANTHROPIC_BASE_URL -u ANTHROPIC_API_KEY -u ANTHROPIC_AUTH_TOKEN`.
- *Kubernetes:* The API key to remove is in the `cma-server-upstream` Secret.

**Under `inference.provider: gateway`** with one long-lived key, the `credentials` block names a variable, as in `env: { var: LLM_GATEWAY_KEY }`.

- *Docker Compose:* You pass that variable to the server yourself.
- *Kubernetes:* Add the key to `cma-server-upstream` under exactly that name, and the server chart passes it on. Order matters: the key must be there before `helm install` or `helm upgrade`, or a new server pod doesn't start. The name may contain capital letters, digits, and underscores. A name that the chart or the server already uses for another purpose is refused, and `HTTPS_PROXY` is one of those.

In both Kubernetes cases, `earlierNames: true` in the server values file means that the Secret has a different name.